Anthropic's Claude Cowork product guide describes how most teams approach building their own plugins. They start with a single skill, a Markdown file of instructions, for their most repetitive task and grow from there. A subagent, which is a purpose-built assistant running in its own context window, gets added when a job is big enough to warrant its own isolated context.